**Taking a workspace off a federation rule in the Claude API**

When a workspace should no longer be part of a workload identity federation rule, the Claude API handles the change through a `DELETE` request. Both IDs go in the path, first the rule's and then the workspace's:

```http
DELETE /v1/organizations/federation_rules/{federation_rule_id}/workspaces/{workspace_id}
```

The credential has to be an OAuth access token holding the `org:admin` scope; an Admin API key cannot stand in for it. The name of this endpoint is Remove Federation Rule Workspace.